**A first-turn wait of up to 30 seconds for one MCP server**

Thirty seconds is the default value of `MCP_TIMEOUT`, and it caps how long a Claude Agent SDK session holds its first turn for one particular Model Context Protocol (MCP) server. HTTP and SSE servers that have a cached tool list are excluded, since they cause no wait at all. The server that this cap applies to is the one that supplies your `permissionPromptToolName` tool.